**Putting a form, chart or dashboard in the chat**

Some answers work poorly as text. A person may need to fill in a form, work with a visualization or use a dashboard instead of reading a description of the data. In the Model Context Protocol (MCP), a server can meet this need by returning an HTML interface that appears right in the conversation, inside a host application like Claude Desktop. These interactive interfaces are called MCP Apps. One example is the Excalidraw MCP App, which can draw a sequence diagram within a Claude conversation.